The time a Claude API response spends being generated is roughly its output tokens divided by output speed, which leaves two ways to shorten it. One is to cut the number of output tokens, a change that adds no cost. The other is to pay for the lever called fast mode. Because both move the same part of task time, `/claude-api latency-optimize` names fewer output tokens when a user asks whether fast mode is worth it, so the paid option is not the only answer offered.